One self-contained file per project, with zero setup, is how a Claude marketplace listing describes the storage of a Jira-like project tracker for AI agents. The file is a SQLite database called `.tracker.db`, and it holds the tracker's data for that project. It belongs to the plugin Saga — Project Tracker for AI Agents.